**Q: The Stop button in the road trip planner only hides the output on my side, doesn't it? The agent keeps going?**

It does more than hide output. In the road trip planner quickstart for Claude Managed Agents, stopping is a real API action. Pressing the button POSTs a `user.interrupt` event to the session, through the app's `/api/interrupt` route, and the agent winds down. The session then emits `session.status_idle`, and that event is what flips the UI back to its ready state. So the page follows the session's own report that it has gone idle.